**Why a Remote Control server keeps starting in `worktree` mode**

Suppose a Claude Code server for Remote Control comes up in `worktree` mode although no flag asked for it. An earlier action in your terminal explains it. You may have typed `2` at the `Spawn mode for this project:` prompt (typing `1` picks `same-dir`), or pressed `w` during an earlier run to switch modes. A `w` switch is remembered even on a run launched as `claude remote-control --spawn same-dir`. Either action sets the project's saved spawn mode.